People Search and Email Finder are two features of the Enrichley plugin for Claude that work at the level of individual contacts. People Search finds decision-makers at target companies. Email Finder then finds the work emails of those people and verifies them, and this includes addresses on catch-all domains. For Email Finder, Enrichley charges only for emails that are verified.